**Drafting an on-call runbook. Sessions versus deployments in Managed Agents on Claude Models on Google Cloud (Anthropic managed): same shutdown procedure?**

They need separate entries.

For a running session, send a `user.interrupt` event by itself, with no other events alongside it. Once the session's status is `idle`, you can archive it or delete it.

For a deployment, which starts runs on a schedule, pause it or archive it.

Add a warning to both entries that revoking an identity's access does neither job. Access is checked at creation, so a session keeps going after its creator loses access. A deployment likewise doesn't re-check its creator's access on each scheduled run, so its runs continue until someone pauses or archives it.